A response from Claude that stops on `max_tokens` is never stored in the conversation history by Anthropic's sample program for async tools, and the program doesn't continue after it. The same treatment applies to any stop that is neither a tool call nor the end of Claude's turn: the response stays out of `messages` and looping ceases. This behavior belongs to the example Python async tool loop for the Messages API.